**Anyone have an example payload of the Google token used for Claude API federation? I want something to compare mine against.**

A decoded Google identity token for Workload Identity Federation to the Claude API looks like this, with the numeric IDs shortened:

```json
{
  "iss": "https://accounts.google.com",
  "aud": "https://api.anthropic.com",
  "sub": "104892...",
  "azp": "104892...",
  "email": "inference-worker@my-project.iam.gserviceaccount.com",
  "email_verified": true,
  "exp": 1775527120
}
```

When comparing, check that `iss` is Google's issuer and that `aud` equals the audience you register with Anthropic. The `sub` value is the Google service account's opaque numeric unique ID, and `email` is its readable address; your federation rule should match both. If `email` is absent from yours, confirm that the metadata server request included `format=full`.